**Matching aliases that spelling cannot connect**

"Buzz Aldrin" and "Edwin Aldrin" are the same person, yet edit distance, token-level Jaccard and blocking rules fail to link them; those string-similarity methods are suited to typos. To merge aliases like these, the Claude Cookbook knowledge graph guide hands the names to `claude-sonnet-5-5` and asks for clusters, working through one entity type at a time (PERSON, ORGANIZATION, LOCATION, EVENT, ARTIFACT). In the guide's Apollo example run, "Edwin Aldrin" was listed as an alias of "Buzz Aldrin". This clustering technique is Claude-driven entity resolution.